Responsibility for investigating possible misuse under Enterprise Frontier Safeguards (EFS) on Amazon Bedrock follows the bucket: whoever holds it, the platform or its end customer, handles the review. That party has 7 calendar days after a Case arrives to go through the transcripts that automated review flagged, investigate, and write an answer named after the Case's ID, `review-responses/CASE_ID.json`. The list of flagged transcripts comes in a Safety Case file, found in the same bucket under `review-cases/`.